Inputs and outputs arrive together when Java code asks for the files of one Managed Agents session: a CSV mounted at the start is listed next to whatever the agent wrote. A download loop therefore checks `entry.downloadable().orElse(false)` on each listed entry and skips it when the result is false. The listing itself comes from `client.beta().files().list(...)` in the Anthropic Java SDK, with the beta `managed-agents-2026-04-01` set through `.addBeta(...)` and the session selected by `scopeId(session.id())` on the `FileListParams` builder.